An alert in a patent-search tool fires whenever a Claude model seems to skip caching. It tripped on a retry after a refusal: the fallback model was seeing this long conversation for the first time, yet it reported zero cache writes.

Nothing is broken. The retry carried a token from fallback credit, the Messages API beta (`fallback-credit-2026-07-01`) that bills a retry as if the conversation had been on the second model from the start. On redemption, the credited tokens are counted in `cache_read_input_tokens` and no longer in `cache_creation_input_tokens`:

```json
{
  "usage": {
    "input_tokens": 32,
    "cache_creation_input_tokens": 0,
    "cache_read_input_tokens": 100000,
    "output_tokens": 264,
    "fallback_credit": { "status": { "type": "redeemed" } }
  }
}
```

Here 100000 tokens show up as reads, which cost less than writes. The alert should allow for this pattern whenever `usage.fallback_credit` says `redeemed`.